A project coordinator could browse inside the desktop app until IT added one internal domain to a network list. Now the app's own browser is restricted, and she wants to know why.

Her company uses Claude Desktop on 3P (third-party deployments), where the managed key `allowedEgressHosts` lists hosts for chats, tasks and Code's sandbox. The same list also affects the built-in browser. That browser becomes limited in two cases: when the list is empty, and when it holds any plain entry other than `*`. A plain entry is one not limited to web fetch, like the one IT added:

```json
{"allowedEgressHosts": [{"host": "*.corp.com"}]}
```

A plain `*` entry does not itself trigger the limit, but it stands for all hosts, and with `tools` left out, commands can reach them too. IT should consider that before using it.